`base44-sdk` is the skill in the Base44 plugin for Claude that covers the base44 SDK (software development kit). The plugin's marketplace listing defines the SDK as "the library to communicate with base44 services". Within a project, the library is used to communicate with remote resources, among them entities, backend functions, realtime actors and AI agents.